**New workbook or existing file: how the xlsx skill's rules differ**

Anthropic's xlsx skill, a set of spreadsheet instructions for Claude in the anthropics/skills repository, treats a workbook that Claude creates differently from a file that Claude is asked to edit.

| Question | Workbook Claude creates | File Claude edits |
|---|---|---|
| What sets the style? | A professional font (Arial, Times New Roman) throughout, unless the user says otherwise | The file's own conventions, matched exactly, which override every guideline in the skill |
| Which cells take input? | If someone will fill it in, a short legend names the cells to edit | The designated input cells, found first by their distinct font color, fill or shading |
| Is there an example row? | One row of realistic values shows the expected format in a fill-in workbook | Such a row is never added |
| What about formulas already present? | None exist yet | Every existing formula is left untouched |

Two requirements apply to every output. The first is literal compliance with the user's spec: exact tab names, exact column headers and the formula that the user spelled out. A redesign that computes something else fails, however elegant it is.

The second is zero formula errors. Claude is told never to ship while the skill's recalculation script, `recalc.py`, reports `errors_found`. The single exception concerns sound formulas that show `#NAME?` because they depend on an entry in `not_computed`, the script's list of formulas that LibreOffice cannot evaluate. Editing adds a burden of proof, because an error Claude introduced looks exactly like one it inherited. To show that an error predates the edit, Claude is to load the original file with `data_only=True` and look at that cell.